The Meta-Framework (Skill 9) of the scientific-problem-selection skill in Anthropic's Bio-Research plugin sets two red flags for Skill 4, the Parameter Strategy step in which project parameters are identified as fixed or floating. A project with more than 2 fixed parameters is over-constrained. A project with zero fixed parameters is under-constrained. In either case, the researcher goes back from Skill 4 to Skill 1, the ideation step.